**House rules for new contributors: streaming Claude from our Java codebase**

Our services call the Claude Messages API through the Anthropic Java SDK. An accumulator, in the rules below, is the SDK helper that turns stream events into the final message.

**Rule 1: match the accumulator to the client.** Code on `client.messages()` uses `MessageAccumulator`. Code on the beta client, `client.beta().messages()`, uses `BetaMessageAccumulator`.

**Rule 2: start from the known imports.** For a stream from `client.messages()` they are:

```java
import com.anthropic.core.http.StreamResponse;
import com.anthropic.helpers.MessageAccumulator;
import com.anthropic.models.messages.Message;
import com.anthropic.models.messages.RawMessageStreamEvent;
```

**Rule 3: ask for the result in the form that the request calls for.** An ordinary request ends with `accumulator.message()`, which returns a `Message` and throws if part of the stream is still unread. A structured output request passes its class, as in `accumulator.message(BookList.class)`, and receives the typed message.

**Rule 4: expect several streams from the tool runner.** Calling `toolRunner.streaming()` does not turn tool execution off. The runner still runs the tools, and it produces one `StreamResponse` per turn.

**Rule 5: put the input check where it can take effect.** Tool input that was cut off or is not valid JSON comes back as `{}`. When our code invokes the tool directly, it examines `stopReason()` and the input beforehand. When the streaming runner invokes it, a call that `max_tokens` truncated is skipped, but a call with invalid JSON is executed, so every tool that the runner can reach validates its input as its first step.